**How much would we save by pre-fetching tool inputs and turning our interactive agent into one batch request, and what's the catch?**

In the worked example in Anthropic's cookbook, flattening a tool loop into a single Claude API batch request ran at roughly half the cost of the interactive configuration. Take that as directional until you measure your own workload.

The catch is that this is an architecture decision and not a parameter you flip. Supplying inputs up front changes how the model reasons, and the flattened run in that example held its pass rate less firmly. Cache hits inside a concurrent batch are also best-effort. Compare both designs on your eval using cost per completed task.